**Before an edit lands on a file that matters**

Claude asks to insert a module docstring at the top of a source file that a project depends on. Two things should happen in your application ahead of the write. The values in the call need validating, every one of them, so that nothing changes unintentionally. The file also needs a saved copy, which is always required before edits to important files are allowed. These are the validation and backup warnings for the Claude API text editor tool, whose name in requests is `str_replace_based_edit_tool`.